On clear nights, an amateur observatory's scheduler asks the Claude API what to point the telescope at next, once every 90 minutes. The equipment notes and target catalog never change, yet each call processes them from scratch, even after the developer picked the longest storage time.

Claude prompt caching has two lifetimes (TTLs) for a cached prefix: 5 minutes by default, and 1 hour with `"cache_control": {"type": "ephemeral", "ttl": "1h"}`. The timer runs from the start of the request that writes or reads the entry. When more than an hour separates the starts of requests that share the prefix, the entry has expired under either setting, so neither TTL helps directly.

Two options remain. The scheduler can re-warm the cache on a schedule, known as pre-warming, or it can accept the cold miss on each call.